**Finding the case where an MCP tool misbehaves**

Once a Model Context Protocol (MCP) server is known to start, handshake and report its capabilities, the next job is tracking down the particular case where one of its tools goes wrong. That search is quick with forms driven by schemas, results that are rendered for reading, and a Protocol tab sitting next to both. The MCP Inspector's web client provides all of these, so the recommended loop moves from the Inspector's CLI to the web client at this point.